**`guest_policy` in the Claude Tag API**

`guest_policy` is a Slack channel setting in the Claude Tag API, which is in beta for organizations on a Claude Enterprise plan. It controls what Claude does while a Slack guest is in the channel, and also in channels shared with another company. The value is an object with a `type`: `{"type": "restrict"}`, `{"type": "channel_only"}`, or `{"type": "allow"}`. Some setting values aren't available in every channel or organization.

```json
{"settings": {"guest_policy": {"type": "channel_only"}}}
```